Developers who wanted to write frontend skills of their own (instruction documents that Claude loads when a task calls for them) were directed by Anthropic to skill-creator. Those looking for a starting point for distinctive interfaces had two options: exploring the frontend design cookbook, or trying the then-new frontend design plugin in Claude Code. These recommendations came at the end of Anthropic's November 12, 2025 article "Improving frontend design through Skills."